**Top-level `cache_control` in the Claude Cookbook latency recipe**

`cache_control`, set at the top level of a Messages API request, turns on automatic prompt caching in the Python Claude Cookbook recipe "Multi-agent teams under latency pressure and budgets". Caching matters there because agent histories fill up with tool results. The recipe's clock line, for example `[elapsed 252s]`, is new on every call but is appended at the tail of the conversation, so everything ahead of it is normally still a cache hit on the next call.